**Claude memory tool: HIPAA eligible or not?**

Eligible. The memory tool, which lets Claude store and retrieve files across conversations, is eligible for HIPAA readiness when used as the `memory` tool on `/v1/messages`, the Messages API endpoint. Its data handling entry for HIPAA reads simply "Eligible" and lists no further details or restrictions.

The zero data retention (ZDR) entry differs on that point. The tool is ZDR eligible too, but that status carries a qualifier: restrictions apply to Covered Models. No such qualifier appears beside the HIPAA status.